# Worked example: fetching a file through Microsoft Foundry

A developer who reaches Claude through Microsoft Foundry has a file's ID and wants the file's content. The method for this is Download File in the beta Files API, a GET request whose path is `/v1/files/{file_id}/content`.

**Building the URL.** On Foundry the hostname starts with the resource name, followed by `.services.ai.azure.com`. The segment `/anthropic` comes next, and then the method's path. She stores the resource name in `ANTHROPIC_FOUNDRY_RESOURCE` and the file's ID in `FILE_ID`.

**Adding credentials.** Foundry requests carry the key in a header named `api-key`. She keeps it in `ANTHROPIC_FOUNDRY_API_KEY` and runs:

```bash
curl https://$ANTHROPIC_FOUNDRY_RESOURCE.services.ai.azure.com/anthropic/v1/files/$FILE_ID/content \
    -H 'anthropic-version: 2026-10-21' \
    -H "api-key: $ANTHROPIC_FOUNDRY_API_KEY"
```

**Preparing for failures.** Before putting the command in a script, she goes through the error codes specific to Download File. Two of them have names that start with `file_`, and she notes that they come with different statuses:

- `file_not_downloadable` is returned with HTTP status 400.
- `file_expired` is returned with HTTP status 404.

Her first draft of the script treated both as 404s, which would have missed `file_not_downloadable`. She corrects it by comparing against the code string in `error.details.error_code`. She also records that `file_expired` is the single 404 among the method's six specific codes, while the remaining five, `file_not_downloadable` included, all use 400.